**Q: If I send a photo from my phone to a Claude Code session, does it end up on my laptop?**

That depends on the kind of session you are messaging. For a Remote Control session, yes: files you attach from the web or mobile app, and photos you attach from the mobile app, are saved on your machine in `~/.claude/uploads/<session>/`. They stay there until they are older than the `cleanupPeriodDays` retention setting (30 days by default), at which point Claude Code deletes them.

For a cloud session, no. An attachment to a cloud session is stored in that session's own cloud environment, so you won't find it in `uploads/` or anywhere else on your machine.